Recovering when something fails, orchestrating multiple agents and supplying an execution environment for tool calls are among the parts of the agentic loop that a team can leave to Anthropic. In this arrangement the agent runs on Anthropic's infrastructure, and the team's job is to specify three things: the task, the tools and the guardrails. This is how responsibilities are split when building with Claude Managed Agents.